After a drone-survey report writer was moved to a different platform, its first request was rejected, although the same body had worked the day before. The body contained a caching switch at the top level of the request:

```json
"cache_control": {"type": "ephemeral"}
```

That field enables automatic prompt caching, and its availability depends on the Claude model and the platform. Where it is unsupported, the top-level field is rejected. Caching there relies on explicit markers only, attached to content blocks. The developer removes the top-level field, marks the last system block, and for ongoing conversations marks the last content block of the newest turn:

```json
"system": [
  {"type": "text", "text": "<report instructions>", "cache_control": {"type": "ephemeral"}}
]
```

```json
messages[-1].content[-1].cache_control = {"type": "ephemeral"}
```

Support for automatic caching should be confirmed for the target model and platform before any such move.